Cutover to Claude Platform on AWS happens on your own schedule. The organization created at sign-up is independent of your existing Anthropic organization, and both can serve traffic in parallel. No hard cutover is needed: shift workloads gradually until all traffic runs on the new organization. Billing stays separate during the transition, and the existing organization keeps its current billing.